The Compliance API has to be on before you send requests to a workspace that uses Enterprise Frontier Safeguards (EFS), and it needs to stay on. Requests sent while it's off might not have a Transcript, even after you turn it on. For the EFS beta on Claude Models on Google Cloud (Anthropic managed), check the **Compliance API** toggle on the Claude Console's Compliance page (platform.claude.com/data-controls/compliance).